A hydrophobic binding interface is acceptable on a designed binder, but a large hydrophobic patch on its free surface warns of aggregation and non-specificity. For that reason patch areas and SAP-like scores, which measure exposed hydrophobicity around each residue, are calculated separately for the non-interface surface and for residues within 4–5 Å of the target. The interface hydrophobic fraction is reported too, with a note that BindCraft holds binder surface hydrophobicity under 35%. This split by face is prescribed in the developability reference of Anthropic's Binder Gauntlet skill (anthropics/life-sciences).